A policy researcher named Idris has a project with many moving parts. He needs to gather background material, pull details from several websites, and draft a document from what he finds. So far he has been pasting fragments from one window to another and losing track of which step he is on.

Claude Cowork fits this kind of job, because it is where a person delegates multi-step work to Claude. The method has four parts. Idris sets up a workspace, gives Claude context about the project, runs task loops, and uses plugins. Plugins in Cowork serve research, documents, and browser tasks, which match the three kinds of work in his project. The course "Introduction to Claude Cowork" teaches these four parts.